**Q: I'm writing the agent loop for Programmatic Tool Calling, and I figured each response carries one kind of content, either text or tool calls. Is that safe to assume?**

No, a single Claude API response can mix several block types. In Programmatic Tool Calling (PTC), Claude writes code that calls your tools from the code execution environment. One response in the Claude Cookbook example (November 24, 2025, claude-sonnet-4-6) had stop reason `tool_use` and 6 content blocks. It opened with a Code Execution Result block holding the previous script's output. A Text block followed, then a Server Tool Use block containing new code, then Tool Use blocks for the `get_custom_budget` calls that the new code made. Have your loop check the type of each block.